**Why private Claude Tag work bills to your seat**

Work billed to your seat, attributed to you and done through your personal connectors is what you get when you have connected a Claude account and message Claude Tag privately in Slack. No channel exists to scope that conversation, so your account carries it. A pull request opened this way still shows the Claude GitHub App as its author, and the app is limited to repositories you connected on your own account. This is how a one-to-one direct message (DM) behaves in Claude Tag, which is available on Team and Enterprise plans.